Trying Anthropic's Python orchestration mode example for a grant-writing assistant, a developer sees it stop after one turn with no more than two subtasks. She expected a long run on the Claude API, with many subagents working in parallel.

The thing to check is the `DOC_TEST_MODE` environment variable. The file reads it at startup and shrinks its limits when it is set:

```python
DOC_TEST_MODE = bool(os.environ.get("DOC_TEST_MODE"))
MAX_TOTAL_SUBTASKS = 2 if DOC_TEST_MODE else 200
MAX_SUBAGENT_TURNS = 1 if DOC_TEST_MODE else 15
MAX_MAIN_TURNS = 1 if DOC_TEST_MODE else 30
```

The check exists so that an automated docs harness can confirm the file compiles and finishes quickly, skipping the full orchestration. Anyone running the example personally should leave the variable unset, which restores 200 subtasks, 15 subagent turns and 30 main turns. The example also uses mid-conversation system messages, which require a supporting model and platform.